**62.5% in production, 60% building Skills**

Two percentages in an Anthropic case study show how far Claude spread through individual departments. The first, 60%, is the share of licensed users creating Skills on a team of 15 strategic program managers called Enterprise Transformation. The second, 62.5%, is the portion of Marketing's submitted use cases that reached production, among the company's highest conversion rates, with AI-powered live chat, personalized social content at scale, SEO optimization and competitive intelligence all live. Both departments belong to Jamf.